No confirmation from the advisor is required when Claude is only looking something up in a portfolio system that runs reports and supplies no structured holdings. Finding a household or an account counts as such a lookup, as does checking an account's owner, address or current value, seeing which reports are available, or viewing the parameters a report takes. This treatment of lookups as reads comes from `partials/rules/report-only-systems.md` in the Claude for Financial Advisors plugin from Anthropic, under the line "Lookups go ahead; a report run is confirmed first."